**Timeline: When Claude Works for Portfolio Managers and Deal Partners**

This timeline arranges by timing several front-office uses of Claude described in Anthropic's guide "The AI Investment Firm."

**Overnight.** A scheduled task compiles the market updates that bear on the team's book of positions. Five kinds of input are named: news, broker commentary, pre-market moves, portfolio-company updates and model changes. The task ranks these items by position size and move.

**Before the day starts.** The ranked material goes out as a one-page brief. The team chooses the channel, such as email, Slack or a dashboard.

**The first hour.** According to the outcome the guide states, portfolio managers and deal partners spend this hour on the brief's top-ranked positions and companies. The same outcome statement has Claude answering scenario questions in the analyst's model.

**When a scenario comes up.** A what-if question might be "gross margin down 200 basis points and the buyback halves" or "exit at 9x in year four." Claude flexes the drivers, meaning it changes the input assumptions, in the analyst's Excel model and reports exactly which cells changed. With that list the team can verify the math one cell at a time and keep the discussion on whether the assumptions hold.

**Before committee.** Ahead of an idea or a deal reaching committee, Claude reads the associate's diligence file and compares it with two references: the firm's checklist and its past deals. It produces a list of what is missing, thin or unsupported, and the partner begins the review from that list.